**Every turn starts a new Managed Agents session**

A fresh session on each chat turn is a symptom listed in the debugging table of the TypeScript MCP server quickstart for Claude Managed Agents in anthropics/claude-quickstarts. The recommended remedy is tighter Project instructions for the frontend Claude, the one that relays the user's words to the backend agent. The quickstart's suggested instructions call `create_session` on the first user turn and say "On later turns: `send_message` → `wait_for_idle`." The underlying cause of the symptom is that the frontend isn't carrying `session_id` from one call to the next.